Scaling laws that hold for natural language models also appeared to hold, in the same way, for AI trained on real-world health records. That observation was reported by Seth Hain, SVP of R&D at Epic, during his conversation with Anthropic's Jonathan Dahlberg at "The Briefing: Enterprise Agents," where he said there was "so much potential" in the work. The systems in question were Epic's internally built medical event models.